`maxRetries` and `timeout` work together in the Anthropic TypeScript SDK. Left at their defaults, `maxRetries` is 2 and `timeout` is 10 minutes. A Claude API request therefore gets up to three attempts, and the 10 minutes apply to each attempt separately. When an attempt exceeds the limit, the SDK tries again. `APIConnectionTimeoutError` reaches your code only after the last attempt has timed out as well.